**Ran /init, got a CLAUDE.md. Now what?**

Anthropic's guide to CLAUDE.md files suggests four next steps once Claude Code's `/init` command has generated that starter file of project context. First, review the generated content for accuracy. Second, add the workflow instructions Claude couldn't infer from the codebase, such as branch naming conventions, deployment processes and code review requirements. Third, remove any generic guidance that doesn't apply to your project. Finally, commit the file to version control so that your team benefits from it too.